**Prefix check and model check**

The prefix check and the model check are two separate tests that the Claude API applies to replayed `thinking` blocks on models with preserved thinking, such as Claude Fable 5.1 and Claude Haiku 5.5. The prefix check requires the system prompt, tools and earlier messages to match what the block's signature recorded, and it reports `prefix_binding_mismatch` entries after an edit. The model check decides whether the current model can read the block, and it reports `model_binding_mismatch` entries when it cannot. Both report into the same response. They are counted apart, because only `prefix_binding_mismatch` measures edits made by the application.